**Undoing a registration from a script**

You registered a Google Cloud Storage bucket for Enterprise Frontier Safeguards (beta) and want Anthropic's record of it gone. That's possible as long as a workspace has never used the record, called an External Storage, and its status then reads `pending_configuration` or `available`. Removal is immediate and leaves the bucket and Anthropic's grants in your project.

```python
import anthropic

client = anthropic.Anthropic()
deleted = client.beta.organization.external_storage.delete(
    "estrg_01SDCCSbTxrXDpWc1phhtcfK"
)
print(deleted.id)
```

The Python SDK's Admin API method for this is `delete`, and its response carries the `id`.